**Two clues for a server tool that never got to run**

The ending of the error message and the prior response's `stop_reason` together explain why a follow-up Claude API request obstructed a waiting server tool. Begin by asking whether the tool is still defined in the request, then consider a `tool_use` stop, then a `pause_turn` stop, and apply only the earliest match. A tool counts as waiting while its `server_tool_use` or `mcp_tool_use` block has no result. The failure reads, in part, `was found without a corresponding ... block`, with the dots replaced by case-specific text.